The `nullable` keyword isn't part of JSON Schema, and it has to be replaced in schemas sent to Claude Sonnet 5.6 for structured outputs or strict tools (tools marked `strict: true`). Most keywords from outside the standard return a 400 error on this model and must be removed. For `nullable`, wrap the original schema in an `anyOf` and add `{"type": "null"}` as a second branch. A nullable number becomes:

```json
{
  "anyOf": [
    { "type": "number" },
    { "type": "null" }
  ]
}
```